**Q: I uploaded a TRES Finance export and the analyzer skill is about to summarize it. What should the very first line say, and how much detail will I get?**

The tres-report-analyzer skill, part of the TRES Finance plugin for Claude Code, covers this in its third step, "Present findings." It instructs Claude to begin with a single line that identifies which report the XLSX file is and what period it covers. Everything after that is meant to stay concise. The skill gives its reason directly: "the user wants insights, not a data dump." So the intended output is a short summary that first orients you to the report and its time span, then moves to the findings, without reproducing the spreadsheet's contents.